**Q: Migration checklist for Claude Sonnet 5 to Claude Sonnet 5.5: is effort a "copy as is" item?**

Mark it as "retest." Claude Sonnet 5.5 supports all five effort levels (`low`, `medium`, `high`, `xhigh` and `max`), but they are calibrated differently. A given level won't yield the amount of thinking it did on Claude Sonnet 5, even though the name matches.

Run a fresh effort sweep, meaning your evals at several values of `output_config.effort`, and pick from those results instead of reusing the old setting. For a first guess, take `high`, which is Claude Sonnet 5.5's default on the Claude API. The exceptions are agentic and latency-sensitive workloads: agentic coding on well-specified tasks starts at `medium`, and chat starts at `medium` or `low`.